Deriving a design identity from the subject is part of how one skill in the Claude plugin marketplace approaches interface work, according to its description. It both designs and builds, and its listed range runs from online stores and marketing sites to web apps and apps for desktop and mobile. That skill is human-design, the only item shown under "What's included" on the Human Design plugin's page.